An installed and authenticated GitHub CLI (`gh`) and a remote called `origin` are needed before Claude Code can take changes through to a pull request with `/commit-push-pr`. Those two conditions are specific to that command. The baseline is a working, configured Git installation and a git repository with a remote, and it applies across Anthropic's Commit Commands Plugin, which provides the command.